**Why agent memory needs its own defenses**

Anthropic's guide "Zero Trust for AI Agents" lays out an agent implementation workflow in phases, and Phase 7 is devoted to safeguarding agent memory. The reason is persistence. An attack aimed at a single session is confined to that session, but memory poisoning, the corruption of context that an agent stores and reuses, carries across interactions and keeps influencing the agent's behavior long after the initial compromise. The guide names three requirements for effective protection: isolation between users and sessions, integrity verification of stored content, and policies that govern how long sensitive context persists.

*Isolation.* Memory isolation enforces strict boundaries between sessions and between users. Where those boundaries are missing, the guide identifies two failures. Poisoned context from one conversation can shape future interactions, and a compromised session can reach data left by previous ones.

*Integrity.* Context integrity validation checks persisted context before the agent uses it. Cryptographic hashes reveal unauthorized modification, and source attribution records where each memory element originated. With both in place, an organization can identify tampering and quarantine memories that came from untrusted sources.

*Retention.* Retention policies put a limit on how long context survives. The guide recommends applying time-to-live values and automatically expiring unverified memory, so that poisoned content cannot stay active indefinitely. High-risk context, such as external inputs or unverified tool outputs, should be kept for shorter periods, which according to the guide reduces exposure without disrupting core operational data.

Each control addresses a different part of the problem. Isolation limits how far poisoned content spreads, integrity checks detect altered content, and retention limits how long unverified content remains in use.